To find the weak point in an explanation of a defect, it helps to break the explanation into links and check which one has no evidence behind it. A single-word cause hides such a link, while a chain exposes it and can be tested step by step. For this reason the root-cause-capa skill, in the Claude for Manufacturing plugin, has Claude state candidates as evidenced chains. Its example runs from material hardness above nominal, through accelerated tool wear, to true position drifting out.